**Q: I never picked a permission mode. Which one does Claude Code start in if my company's policy hasn't loaded yet?**

Auto mode, as of Claude Code 2.1.326 (November 16, 2026). That release changed terminal and VS Code sessions with no mode set to start in auto mode instead of Manual mode when the organization's policy hasn't loaded.

The starting mode isn't always final. The same release changed sessions that start in auto by default to adopt a server-managed `defaultMode` setting once settings load. Such a session goes to Manual mode when two things are both true: settings fail to load with no stored copy available, and policy either fails or requires Manual mode.